**Importing a project whose name is already taken**

Bringing a project into Claude Desktop on third-party (3P) under a name that an existing project already uses doesn't force a decision before the import runs. The import completes first. Afterward, the wizard lists every name clash and lets you pick one of two options for each: **Keep separate** or **Merge into existing**. For example, an imported project called Northwind appears in this list if Claude Desktop already has a Northwind project. The wizard screen where these choices are made is called **Duplicates**.